`first_id` and `last_id` are fields in the response of the Claude API's List Workspaces endpoint (`GET /v1/organizations/workspaces`), each typed as string or null. `first_id` is the first ID in the `data` list and can be sent as `before_id` to get the previous page. `last_id` is the last ID in `data` and can be sent as `after_id` to get the next page. Note that `before_id` isn't accepted with the `user_profile_ids[]` filter.